**Retriever constructor and add_document (Python)**

The Python `Retriever` class for hybrid search in Claude Academy's "Claude with Amazon Bedrock" course accepts any number of search indexes through `*indexes` and stores them in a list. Its `add_document` method loops over that list, so every index, such as the semantic `VectorIndex` and the lexical `BM25Index`, receives each document.

```python
class Retriever:
    def __init__(self, *indexes):
        self._indexes = list(indexes)

    def add_document(self, document):
        for index in self._indexes:
            index.add_document(document)
```